**On what criteria does skill-creator's blind comparator score two outputs?**

The criteria are in the `rubric` object of `comparison.json`, the file that the blind comparator in Anthropic's skill-creator skill produces. Outputs A and B are each scored in two groups. The `content` group covers `correctness`, `completeness` and `accuracy`, while the `structure` group covers `organization`, `formatting` and `usability`. Each output also receives a `content_score`, a `structure_score` and an `overall_score`. This is the entry for output A in the `schemas.md` example, where B's `overall_score` is 5.4:

```json
"A": {
  "content": {
    "correctness": 5,
    "completeness": 5,
    "accuracy": 4
  },
  "structure": {
    "organization": 4,
    "formatting": 5,
    "usability": 4
  },
  "content_score": 4.7,
  "structure_score": 4.3,
  "overall_score": 9.0
}
```